An on-call engineer named Lucía is looking at a log line that says only "403". It comes from a job that fetches the credentials of a Claude Tag Bundle, and the number alone does not tell her what to report to the job's owner.

The job calls List Bundle Credentials, a beta organization endpoint of the Claude API. That endpoint puts its specific error code in the response body, at the path `error.details.error_code`. The status is not enough to tell the cases apart, because `api_key_scope_missing`, `claude_tag_writes_not_enabled`, `compliance_configuration_restricted` and `organization_level_scoped_api_key_required` all share HTTP status 403.

Lucía changes the job to parse the body on failure and log the value of `error.details.error_code` next to the status. The next failure then reads, for example, "403 `api_key_scope_missing`".